A school librarian named Grace is building a reading-week poster in Claude Design. She needs four copies of one book tile and wants a stray shape gone. She has low vision and uses a screen reader, so she also wants to hear that each change worked.

These edits take one shortcut each. Grace first selects an artboard or one of the layers it holds, such as text, a shape, or an image. Then:

- Cmd+D (Ctrl+D on Windows) duplicates it.
- Delete or Backspace deletes it.
- Cmd+Z (Ctrl+Z on Windows) undoes.

The editor sends a short confirmation of each of these to screen readers. If she undoes one step too many, Cmd+Shift+Z (Ctrl+Shift+Z on Windows) redoes it.

Placing a brand-new text layer, artboard, shape, or note on the canvas needs a mouse or trackpad, so Grace asks Claude to add those.